**What comes back after archiving a Claude API memory store**

After a successful archive request, which can't be undone, the Claude API answers with status 200 and the memory store itself, meaning the workspace-scoped container for agent memories. In the example body, three timestamps appear (`archived_at`, `created_at` and `updated_at`) alongside `id`, `name` and `description`. The `metadata` field holds key-value pairs such as `"foo": "string"`, and `type` is `"memory_store"`. The beta Archive a Memory Store endpoint calls this return type `BetaManagedAgentsMemoryStore`.